**Pagination in the Zoom GraphQL API**

The Zoom GraphQL API (beta) uses cursor-based pagination, according to the GraphQL reference in the partner-built Zoom plugin for Claude. A query such as `users(first: 100, after: $cursor)` returns `edges`, and every edge holds a `node` (the record itself) and a `cursor`. Beside the edges sits `pageInfo`, whose fields are `hasNextPage` and `endCursor`.

```graphql
query PaginatedUsers($cursor: String) {
  users(first: 100, after: $cursor) {
    edges {
      node {
        id
        email
      }
      cursor
    }
    pageInfo {
      hasNextPage
      endCursor
    }
  }
}
```